Drift detection for the Anthropic Terraform provider (`anthropics/anthropic`) relies on an ordinary command run regularly. Drift means any change to a managed resource that didn't go through Terraform, and you catch it by scheduling this command:

```bash
terraform plan
```

Put `terraform plan -refresh-only` on the same schedule as well. That second command shows a federation rule that someone enabled in another workspace, provided no `terraform apply` has run since that change.